"This couldn't be checked" and "nothing to worry about here" are different messages, and an advisor who sees a flag absent from a brief will assume the second. So when a check lacks its input, for example the cash balance, an as-of date or the investment policy statement (IPS) target, the flag stays listed along with a statement of what is absent. Claude is given this instruction in the alts-brief skill, which belongs to Anthropic's Claude for Financial Advisors plugin.